**Design guide: two patterns for natural-language access to business data**

Anthropic's enterprise AI transformation guide for retail describes two deployments in which people ask data questions in ordinary language and Claude works out the answer. They are built differently, and a team planning a similar system can compare them on three points.

**Who is asking?** Shopify's pattern serves merchants through Sidekick, its Claude-powered AI assistant. L'Oréal's pattern serves employees doing complex financial and analytical work.

**How does a question become an answer?** In Sidekick, Claude translates a merchant's complex request into actionable insights. That includes converting the question into ShopifyQL queries, a step that used to demand technical expertise. At L'Oréal, Claude orchestrates 15+ specialized agents: it manages the overall workflow and synthesizes results, while specific query types are routed to purpose-built agents. The L'Oréal system queries the company's Beauty Tech Data Platform in natural language and manages user identity and access controls at the same time.

**How is accuracy addressed?** For L'Oréal, the guide says accuracy was critical for building user trust, and the company needed AI capable of math, coding and SQL generation. Accuracy figured in the architecture, where routing to purpose-built agents mitigates accuracy risks. Model selection was also tested: L'Oréal ran rigorous auto-evaluation testing, in which, according to the guide, Claude demonstrated superiority across multiple use cases, particularly complex analytical tasks.